# Onboarding memo: where our Managed Agents setup lives

Welcome to the team. We run on Claude Managed Agents, a beta part of Claude Platform, and we work in Python. This memo explains which tool to use for which change.

**Agent and environment definitions are files.** We keep them in version control and sync them with the CLI command `ant apply`, which is the approach recommended for most Managed Agents users. The CLI and the SDKs both drive the same underlying endpoints. To change an agent, edit its file and open a pull request.

**Use the SDK to inspect agents.** `client.beta.agents.list` and `client.beta.agents.retrieve` show what exists, and `client.beta.agents.versions.list` shows an agent's versions. The resource also has `create`, `update` and `archive`, but no delete method. Please ask before archiving anything. An archive is permanent: the agent becomes read-only, new sessions cannot reference it, and no unarchive exists.

**Deployments have their own controls.** `client.beta.deployments` offers `create`, `update`, `pause`, `unpause`, `archive` and `run`. To look at runs, use `client.beta.deployment_runs.list` and `retrieve`. Our colleagues on the TypeScript dashboard write that second resource as `deploymentRuns`.

**One of our environments is self-hosted.** For that case the Python and TypeScript SDKs expose environment work through three methods: `client.beta.environments.work.poller`, `environments.work.stats` and `environments.work.stop`.

**You don't set the beta header in SDK code.** Managed Agents endpoints require `anthropic-beta: managed-agents-2026-04-01`, and the SDK attaches it to every call on `agents`, `environments`, `sessions`, `vaults`, `deployments` and `deployment_runs` under `client.beta`. If you debug one of those with a raw HTTP request, add the header yourself, next to `anthropic-version` and the API key.